**`builtinBrowserBlockedDomains` in Claude Desktop**

`builtinBrowserBlockedDomains` is a setting available to admins on third-party deployments of Claude Desktop. With it, an admin can block the built-in browser's access to devices on the network. The setting has a limit: it does not block access to local apps, meaning apps on the user's own computer. It is relevant because Claude Desktop's built-in browser now lets a user allow a site to reach their local network.